**New here. The daily Security posture check in the Compliance API talks about "placeholders". What are they, and is there just one type?**

A placeholder is a record you keep to stand in for something that one source lacks, either your stored Activity Feed activities or the endpoint's response. Keep placeholders apart from stored activities.

There are two kinds, distinguished by the decision-table row that creates them and by their key:

| Kind | Key |
| --- | --- |
| Row 10: the response shows an attestation, and you have no stored activity or only ones older than `attested_at` | control plus `attested_at` |
| Rows 9, 11, and 15: accepted risk not shown on a passing control, no stored `control_failed` attestation, or most likely cleared | control alone |